The Cowork side panel in Claude in Chrome, where the extension's side panel runs as a Claude Cowork session, depends on Cowork in the cloud for Enterprise organizations. When the HIPAA configuration is applied to Claude Code (local mode) and Cowork (local mode), Cowork in the cloud isn't available. Users in that setup keep the classic side panel.